An IT administrator gets a ticket from the procurement team: in the Slack channel they share with a supplier, tagging Claude produces nothing at all, not even an error message.

A channel shared with another company is a Slack Connect channel, and Claude Tag is off in those channels by default. A mention there gets no reply and no notice, so the silence the team reported is expected.

An Owner or a Claude Tag admin can turn Claude on for a channel, a workspace, or all of Slack by changing the setting named **How should Claude work in channels with guests**. If the administrator holds neither role, the ticket goes to whoever runs the company's Claude plan.

One limit concerns automated messages: in a Slack Connect channel, Claude reads what apps, bots, and workflows post as context but doesn't reply to them.